More than 90 days before expiry is the deadline for replacing a certificate authority (CA) that you created and gave to the setup component of a Claude Enterprise MCP tunnel. Count back from the end of its validity, which runs 1825 days, or 5 years. These figures belong to the certificate option called "Your own CA".